A graduate student in geology wants to ask Claude a few throwaway questions about rock climbing shoes. He would rather they not sit in the list of chats beside his thesis work, and he is unsure whether his plan includes any way to do that.

Incognito chat in the Claude app covers this. Anthropic introduced it on September 11, 2025, alongside memory, the feature with which Claude remembers a user's projects and preferences. An Incognito chat does not appear in conversation history and does not save to memory. His plan is no obstacle: while memory began rolling out that day only to Team and Enterprise users, Incognito chat was made available to all Claude users. He can ask about shoes in an Incognito chat and his history stays as it was.